The owner of an online homeware shop in Georgia starts her week with three kinds of questions: one about the books, one about parcels on their way to customers, and one about the company vans. She would prefer to ask them all in one conversation, and she only wants answers, with no records edited.

According to its listing in the Claude marketplace, the Waybill.ge plugin lets users ask Claude read-only questions about Balance.ge or 1C (OneSoft) accounting, QuickShipper deliveries and GeoNav vehicles. Read-only means that the questions retrieve information without changing it. If the shop keeps its accounts in either Balance.ge or 1C (OneSoft), she can put the bookkeeping question to Claude in plain language. The parcel question concerns her QuickShipper deliveries, and the van question concerns her GeoNav vehicles, both reachable through the same plugin.